**The same token, seen again and again**

Reading his gateway's logs, Marcus, an engineer at a ticketing company, notices that several of Claude's requests carry an identical token. Later, during a busy stretch, he sees many different tokens in use at once. He wonders whether to reject the repeats.

Both patterns are expected with gateway connections in Claude Tag's Federated agent access, where Claude identifies itself with signed tokens valid for 10 minutes. Claude reuses an identity token for a session's requests to the same gateway for about five minutes, or until the gateway answers 401 to it. A busy session can also use many tokens at the same time. A 401 from Marcus's gateway ends the reuse of that token.

Reuse is specific to gateways. The AWS role, Google Cloud identity, and authorization server connection types use a token for one exchange.